**Cleanup shared by both routes to Claude Enterprise**

Desktop extensions are enabled in Claude Enterprise unless an administrator sets `isDesktopExtensionEnabled` to `false`. Whether all Claude Desktop users leave the cloud provider or each may switch, the remaining cleanup is small, and other keys are left alone. The folder list in `allowedWorkspaceFolders` gets a review before being retained or copied over from a bootstrap server. If the organization doesn't need tasks confined to the VM sandbox, the administrator deletes `requireCoworkFullVmSandbox`.